**Q: So I cloned Zoom's Video SDK samples for Windows, and now I'm wondering where my token and the session name are supposed to go. What do I edit?**

Edit `config.json`. According to the samples reference in the Zoom plugin for Claude, each Zoom Video SDK Windows sample uses a `config.json` file with four fields. The reference shows this example:

```json
{
  "jwt": "your-jwt-token",
  "session_name": "test-session",
  "password": "",
  "user_name": "Bot"
}
```

Your JWT token goes in `jwt`, replacing the placeholder, and the session name goes in `session_name`. The remaining two fields are `password`, shown as an empty string in the example, and `user_name`, shown as "Bot".